Engineering leaders today face four expectations within the same finite time: taking in more context, making higher-quality decisions, remaining hands-on, and creating clarity across a surface area that keeps growing. Discussion of AI in engineering mostly centers on changes to the IC, or individual contributor, role, yet the leader's role is shifting too. That is the argument made in the description of the webinar "AI as an Engineering Leadership Multiplier," listed on claude.com for Oct 8, 2026.